A documentation lead named Hana keeps a folder of plain-text help articles. She wants an assistant that can list what is in the folder, read just the middle of a long article, fix an outdated product name, add a warning at a particular line, and start a new article. She asks her team's developer whether that means designing five separate tools.

One tool covers all of it. Claude's Text Editor Tool lets Claude view the contents of a file or a directory, view a specific range of lines in a file, replace text in files, create new files, and insert text at specific line numbers. Each of Hana's wishes maps to one of those abilities.

Only the tool's JSON schema, the description of its operations, is built into Claude. The developer still writes the code that carries out each file operation Claude requests.